LiteParse is an open-source parser offered by the makers of LlamaParse. The LlamaParse listing in the Claude marketplace says that it works well for text-heavy PDFs with straightforward single-column layouts, provided they have no tables, charts, or scanned pages to interpret. The tool list of the LlamaParse plugin for Claude includes one named `parseWithLiteParse`.